Bringing up a second cluster in another data center, a video-editing startup's engineer wonders whether to generate a new signing authority or keep the one made for the first cluster. Both clusters serve the same connection from claude.ai to the render queue server.

Reuse is allowed with the **Your own CA** option of an MCP tunnel in Claude Enterprise, where you supply the certificate authority (CA) and the Helm chart's setup component receives it. Three conditions apply: you created the CA for this option, it is active on the tunnel, and setup hasn't refused it. Several clusters sharing one CA is such a case. Take the existing `ca.crt` and `ca.key`, skip creating a CA and skip adding it to the tunnel, and continue by giving the CA to the setup component. Once its Secret exists, delete your working copy of `ca.key`.